# Lecture Notes: Thread Scope and Session Scope

Much of the behavior of multiagent sessions in Claude Managed Agents (beta) follows from asking whether something belongs to a thread or to the whole session. A thread is one agent's context-isolated event stream. The primary thread is the coordinator's and is the session-level stream, while subagents run in child threads.

## Scoped to a thread

**Message direction.** "Sent" and "received" describe the thread whose stream carries the event. On the primary stream, `agent.thread_message_sent` is the coordinator handing out a task or follow-up, and `agent.thread_message_received` is an agent's report or question. Those meanings do not transfer to other streams. Suppose the coordinator asks a worker to summarize a file. The primary stream records the request as `_sent`, and the worker's stream records the identical request as `_received`. At that moment the worker has finished nothing, which shows why "`_received` means a subagent is done" breaks on child streams.

**Live previews.** The `event_deltas[]` parameter streams text as it is generated, but only for the thread being read. On the session-level stream it previews the primary thread. No parameter brings a child's previews there, and the child's stream has to be opened instead.

**A consequence of both.** A worker's reply to the coordinator travels as `agent.thread_message_sent`, which is never previewed. A worker that only reports back therefore yields no deltas, even with a correct opt-in on the right thread. Its prompt must have it write the answer as a plain assistant message in its own thread and report afterward.

## Scoped to the session

**The budget.** One cap covers all threads and cannot be split among them. Pricing still looks at the individual thread, since each thread's consumption is counted at the price of the model that served it, but the amounts all accumulate against the single cap.